A developer building a browser-based language tutoring site has to decide how sharp each student's video tile should be, and she wants to know which resolutions she can ask for. The Zoom Video SDK for Web answers this with its `VideoQuality` enum, imported from `@zoom/videosdk`. The video-sdk/web skill in the Zoom plugin, a partner-built plugin in Anthropic's knowledge-work-plugins repository, lists five values, each with a number:

```javascript
import { VideoQuality } from '@zoom/videosdk';

VideoQuality.Video_90P   // 0
VideoQuality.Video_180P  // 1
VideoQuality.Video_360P  // 2 (recommended for most cases)
VideoQuality.Video_720P  // 3
VideoQuality.Video_1080P // 4
```

The skill recommends `Video_360P` for most cases, so she starts there. She passes the value when attaching a participant's video, as in `await stream.attachVideo(userId, VideoQuality.Video_360P)`, where `stream` is the media stream obtained after joining the session.